**Decision guide: will a different credential get my call through a limited sandbox?**

In Claude Managed Agents (beta, header `managed-agents-2026-04-01`), a `limited` cloud sandbox restricts a set of Claude API calls. Developers holding something other than an API key can find their case below. The errors named here roll out in stages from December 14, 2026, so success before or shortly after that date does not show that a call is exempt; move it anyway.

**You hold a Claude API access token.** Treat it as you would an API key, because the failing cases are identical.

**You run a self-hosted worker inside the sandbox.** The worker delivers its tool results as session events, and sending session events is restricted for every key. Expect 400 for credentials from the session's organization, and either 400 or 403 for credentials from another organization.

**You trigger a Claude Code routine.** The routine's token is what counts as the key. If another organization owns it, the trigger request returns 403, and trusting that organization does not lift the error.

**You hold some other Claude credential from another organization.** Every call on the restricted lists fails with it.

**You plan to borrow an API key from another organization.** This widens the set of failures. Messages API, Message Batches API, Models API and similar requests return 403. Uploading or downloading a file returns 404, and the rest of the Files API returns 403.